**Q: I'm writing a parser for the Compliance API's effective organization settings response. Why is `value` sometimes a boolean and sometimes an object?**

Its shape depends on the row. In the response from `GET /v1/compliance/organizations/{org_uuid}/settings`, every item in `settings` has `name`, `type` and `value`. Branch on `type`, which is one of `boolean`, `integer`, `string_list`, `provisioning_mode` or `data_retention`. Three sample rows show the range:

```json
[
  {"name": "content_redaction_enabled", "type": "boolean", "value": true},
  {"name": "ip_allowlist_ip_ranges", "type": "string_list",
   "value": ["10.0.0.0/8", "203.0.113.0/24"]},
  {"name": "data_retention_periods", "type": "data_retention",
   "value": {"chat": {"type": "fixed", "timescale": "day", "duration": 90}}}
]
```

The `type` nested inside the retention value (`fixed`) belongs to that value and is distinct from the row's own `type`.